**CA fingerprint check: scope and addressing**

The CA fingerprint check on a Claude Enterprise MCP tunnel collects the certificate authority (CA) fingerprint of every install of that tunnel. Stopped installs count, and so do installs that share a cluster or host.

| Install type | How to address it |
| --- | --- |
| Helm | Its own name and cluster context |
| Docker Compose | Its own deployment directory |
| Added host | Uses the CA of its first host |

An Owner then compares the fingerprints with **Certificates** on the tunnel's page in claude.ai.